**`/architecture` in the Engineering plugin**

`/architecture` is a skill in the Engineering plugin for Claude. It works on architecture decision records, abbreviated ADRs, in two ways: it can create an ADR, or it can evaluate one. The same plugin also includes `/system-design`, which has a different job, namely designing systems, services and architectures. Where an admin manages plugins, the Engineering plugin may not be available yet.